**What are the first steps for making a skill according to Anthropic's skill-creator guide, and where does that guide live?**

A copy of the skill-creator guide is kept in the anthropics/claude-plugins-official repository as `skill-creator-original.md`, a reference file inside the skill-development skill of the plugin-dev plugin. A skill, in its terms, is a modular package of knowledge, workflows and tools that extends Claude's capabilities. The guide's Skill Creation Process opens with four steps:

1. Understanding the skill with concrete examples
2. Planning the reusable skill contents
3. Initializing the skill
4. Editing the skill

Packaging and iteration follow as Steps 5 and 6. The steps are meant to be followed in order and skipped only when there is a clear reason they don't apply.